Level 3 of Anthropic's Claude Cowork maturity model covers bundling skills, building one's own, and scheduling them to run on their own. A skill is one markdown file that runs the same task the same way every time, and at this level it returns analysis or runs a daily workflow. Anthropic's illustrative example is a morning briefing that fires at 7:30am and pulls calendar, pipeline and overnight Slack into one page.